A successful response did not prove that fast mode had been applied on Claude Opus 4.6 once the feature was removed there on June 29, 2026. The Claude API still accepted `speed: "fast"` for `claude-opus-4-6`, but it served the request at standard speed and dropped the premium pricing. To confirm which speed a given call received, a developer read the response's `usage.speed` field.